**"API key not set" in the claude-quickstarts autonomous coding demo. Fix?**

Make sure `ANTHROPIC_API_KEY` is exported in your shell environment. That is the fix given in the README of the Autonomous Coding Agent Demo, the `autonomous-coding` quickstart in Anthropic's anthropics/claude-quickstarts repository. The variable holds your Anthropic API key, and setting it is one of the demo's prerequisites:

```bash
export ANTHROPIC_API_KEY='your-api-key-here'
```

Replace the placeholder with your own key, then start the demo again from that shell:

```bash
python autonomous_agent_demo.py --project-dir ./my_project
```

Anyone without a Claude API key can sign up for free at console.anthropic.com, according to the repository's main README.